An analyst approved a script the model wrote for Claude Code's REPL. Her plugin then tried to run that same script itself and was refused, although she had allowed it. She thinks something is broken.

It is intended behaviour of the sec-default mod, Claude Code's security default for organizations. A REPL script the model sent stays remembered until the person's next prompt, whether or not it was allowed, and a person's mod (a plugin built on a hooks module) that matches it is refused with no rule asked. The reason is that an allow of a script rests on the session checking the calls the script makes. A mod that wants the script to go ahead passes it on with `next`, the function each `($, e, next)` hook receives:

```
next(e)
```